The owner of a small architecture studio is wary of letting an assistant roam through the firm's tools before he understands what it will do and how long it will take.

The discover-brand skill in the Brand Voice plugin addresses this with an orientation step, so the user knows what to expect. It tells Claude to explain four stages before starting: Search (look through connected platforms for brand materials), Analyze (categorize, rank and report), Generate guidelines (after the report is reviewed) and Save (once the user approves). The explanation also notes that the search usually takes a few minutes, depending on how many platforms are connected. If the owner has questions about the process, Claude is told to answer them first, and to wait for his confirmation before proceeding.